**`OTEL_LOG_RAW_API_BODIES`**

`OTEL_LOG_RAW_API_BODIES` is an environment variable that Claude Code 2.1.111 added on April 16, 2026. Its job was to make Claude Code emit the full bodies of API requests and API responses as OpenTelemetry log events. The stated purpose was debugging. Both directions of the exchange were included: the request that was sent and the response that came back.